**Our MCP form has a dropdown with about 400 entries. Could that be why Claude Code on the web won't show it?**

It could. MCP elicitation lets a remote server ask the person for input during a tool call, and a form request is one that Claude builds from your schema. Claude Code on the web (claude.ai/code) can refuse a form that breaks its rules: no more than 256 options in a choice, no more than 64 fields, and only the field types, string formats, and schema keywords that MCP specification version 2026-07-28 allows. A 400-entry choice is past the 256-option limit, so trim it. Check the rest of the schema too, since a keyword or string format outside the specification can also get the form refused.